Comprehensive Excel models, presentations and expanded analytical outputs were generated in live demonstrations during a session on AI for investment research and financial modeling. The demonstrations showed remote terminal capabilities. They formed one of four topics in the on-demand webinar that Anthropic and British Columbia Investment Management Corporation (BCI) presented on Claude's Financial Analysis Solution.